**Troubleshooting: `/mcp` in the Claude Code CLI has no `computer-use` entry**

*Symptom.* Computer use lets Claude open apps, click, type and see the screen. The Claude Code CLI delivers it as a built-in MCP server named `computer-use`, which is off by default and gets enabled from the `/mcp` list. You run `/mcp` and the server isn't there to enable.

*First check.* Confirm that feature-flag fetching is on. After that, work through the remaining requirements, all of which must hold together.

1. **Operating system.** The Mac must run macOS 14 or later. On an older release the server isn't listed, and the CLI doesn't offer computer use on Windows.
2. **Subscription.** Pro, Max and Ultra plans include computer use, and Team and Enterprise plans have it in public beta. Type `/status` in Claude Code to see which subscription is active.
3. **Authentication.** You have to be signed in through claude.ai. Third-party providers such as Amazon Bedrock, Google Cloud's Agent Platform and Microsoft Foundry don't offer computer use.
4. **Session type.** The session must be interactive. A run started with the `-p` flag is non-interactive and has no computer use.
5. **Team and Enterprise only.** These plans add two conditions: Claude Code v2.1.336 or later, and an Owner who has turned on computer use for the organization.

*Not the same problem.* The message "Computer use is in use by another Claude session" has a different cause. Another Claude Code session holds the lock on your computer and keeps it until that session exits, so exit that session first.